`Anthropic::EnumOf[:a, :b]` defines an enum field in an Anthropic Ruby SDK structured output model, which is a class inheriting from `Anthropic::BaseModel` that describes the JSON schema for Claude's response. An enum field is one whose values are constrained to a fixed set, and the brackets list that set. In this form the permitted values are `:a` and `:b`.

```ruby
Anthropic::EnumOf[:a, :b]
```